**Q: Can I choose where Claude API inference runs? What does US-only cost?**

Yes. The Claude API's data residency controls, introduced on February 5, 2026, let you specify where model inference runs. The parameter is `inference_geo`.

US-only inference is available at 1.1x pricing, which is 10 percent more, for models released after February 1, 2026. The release date is the condition to check. Claude Opus 4.6 launched on February 5, 2026 and Claude Sonnet 4.6 launched on February 17, 2026, so both fall after that cutoff. When you estimate spend for US-only inference on such a model, apply the 1.1 multiplier.